**Reading a 400 or 503 when creating a Skill**

An HTTP 400 from a request that creates a Skill on the Claude API may carry one of five specific codes: `storage_quota_exceeded`, `organization_on_hold`, `cmek_key_network_blocked`, `cmek_key_disabled` or `claude_code_key_creator_not_member`. An HTTP 503 may carry `cmek_context_unavailable`. The place to look for the code is `error.details.error_code` in the response body. These six belong to the beta Create Skill endpoint, `POST /v1/skills`, but a failure there can also be one of the API's general HTTP errors.